**`CLAUDE_CODE_USE_FOUNDRY` in commerce-agents**

`CLAUDE_CODE_USE_FOUNDRY=1` runs the Agent SDK runtimes of Anthropic's commerce-agents repository on Microsoft Foundry. It needs either `ANTHROPIC_FOUNDRY_RESOURCE` or `ANTHROPIC_FOUNDRY_BASE_URL` beside it. Credentials are `ANTHROPIC_FOUNDRY_API_KEY` or Entra ID via the Azure default chain, and model ids are deployment names. The optional `ANTHROPIC_DEFAULT_SONNET_MODEL` and `ANTHROPIC_DEFAULT_OPUS_MODEL` pin the deployment names that the Claude Code CLI uses for its Sonnet and Opus calls.

```python
from shopping_agent_sdk import make_options

options, toolset = make_options()
options.env.update({
    "CLAUDE_CODE_USE_FOUNDRY": "1",
    "ANTHROPIC_FOUNDRY_RESOURCE": "your-resource",
    "ANTHROPIC_FOUNDRY_API_KEY": "your-azure-key",
})
```